**Q: I assume any Zoom account with a valid access token can create test users through the API. True?**

No. The testing guide in the Zoom plugin for Claude (in Anthropic's knowledge-work-plugins repository) says that creating test users through the API requires an admin account. With one, you send a POST request to `https://api.zoom.us/v2/users`, passing the access token in an `Authorization: Bearer` header. The body has `action: 'create'` and a `user_info` object holding `email`, `type`, `first_name` and `last_name`. A `type` of 1 means a Basic user.

```javascript
const response = await axios.post(
  'https://api.zoom.us/v2/users',
  {
    action: 'create',
    user_info: {
      email: 'testuser+1@yourcompany.com',  // Use + alias
      type: 1,  // Basic user
      first_name: 'Test',
      last_name: 'User'
    }
  },
  { headers: { 'Authorization': `Bearer ${accessToken}` }}
);
```